**Three kinds of failure compared: API errors, stream errors and tool failures in the Claude SDKs**

The CLAUDE.md file of anthropics/anthropic-sdk-rust, the repository of the Anthropic SDK for Rust, lists rules that the Claude SDKs share. Three of them concern failures that look alike but are handled differently.

| Failure | How it arrives | How the SDK treats it |
|---|---|---|
| Error for an API response | As an error body | The error exposes four values, whichever class it is |
| Error in a stream | As an `error` event after a 200 response | It never gets the class for a status or a code |
| Failure inside a tool | While the tool runner runs the tool | It goes to the model as an `is_error` tool result |

**API errors.** The body has `error.type`, `error.message` and `error.details`. Inside the details, `error.details.error_code` names the specific failure. Those are the four values that every error for an API response makes available.

**Stream errors.** The HTTP response has already reported 200 by the time an `error` event appears. Code tells these failures apart by the `error.type` that the event carries.

**Tool failures.** A tool that fails is not counted as an SDK failure. The tool runner reports the problem to the model instead.

The Rust crate adds three error rules of its own. Library code does not panic on what the API, the network or the environment gives it. An error message states what happened in lower case and has no full stop. Neither `Debug` nor `Display` output ever shows a credential.